**Comparison: Google and Microsoft tools in the legal plugin's connectors**

Anthropic's knowledge-work-plugins GitHub repository contains the Legal Productivity Plugin, built for in-house legal teams. Its CONNECTORS.md file sorts tools into categories, each written as a placeholder beginning with `~~`. For a category it names the MCP servers that are included and the products listed as other options. Google and Microsoft products appear on both sides of that line, depending on the category.

| Placeholder | Included servers | Other options |
|---|---|---|
| `~~calendar` | Google Calendar | Microsoft 365 |
| `~~email` | Gmail | Microsoft 365 |
| `~~office suite` | Microsoft 365 | Google Workspace |
| `~~chat` | Slack | Microsoft Teams |
| `~~cloud storage` | Box, Egnyte | Dropbox, SharePoint, Google Drive |

Calendar and email follow the same pattern. Google Calendar is included for the first and Gmail for the second, and Microsoft 365 is the alternative named for both.

The office suite category reverses that arrangement. There Microsoft 365 is the included server and Google Workspace is the other option. Microsoft 365 therefore appears three times: once as an included server and twice as an alternative.

For chat, the included server is Slack, and Microsoft Teams is the listed alternative. Cloud storage comes with two included servers, Box and Egnyte, and names three further options: Dropbox, SharePoint and Google Drive. Google Drive appears only among those alternatives, not among the included servers.